`posture_evaluation_failed` is the `error.details.error_code` that the Compliance API's Security posture results endpoint sends with a 503 `overloaded_error` when the result could not be produced. The client waits for `retry-after` and then retries. If the error recurs for one organization on later runs, contact Anthropic support once. A 503 that has no `error_code`, or a 504 `timeout_error`, is a different case: it is a temporary failure, retried with exponential backoff.